**Which ID formats do the user activity filters expect?**

*I have a plain UUID for one of our groups. Will that work in a filter, and does it match only the group's current members?*

A bare group UUID works. In `filter[]` on List User Activity (`GET /v1/organizations/analytics/users`, Claude Enterprise plan, `read:analytics` scope), `rbac_group_id` accepts either that UUID or the tagged id, `rbac_group_...`, as emitted in responses and by the spend-limits API. The other two dimensions take tagged ids: `project_id` uses `claude_proj_...`, and `user_id` uses `user_...` as emitted in responses.

Matching isn't based on who is in the group now. The endpoint uses time-of-usage attribution, so an `rbac_group_id` filter matches users who held the group at any point during each UTC day that the request covers.